**Q: Can't I duplicate a slide by just copying slide2.xml to a new filename inside the unzipped deck?**

The pptx skill in Anthropic's anthropics/skills repository says never to do that. A new slide needs registrations in the package, and the skill's `add_slide.py` script performs all of them and reports what it made. It also works directly on a file:

```bash
add_slide.py deck.pptx slide2.xml -o out.pptx
```

Pass `-o` in that form, or the script rewrites the input deck in place. Be aware of one limit of duplication. The copy still references its source slide's chart, SmartArt and embedded-object parts instead of cloning them, so editing the chart on one slide changes it on the other.